**A new developer joins us Monday. Can Claude Code write up how I use it so that they don't start from zero?**

Yes, with `/team-onboarding`. Claude analyzes your Claude Code usage history from the past 30 days, covering your sessions, commands and MCP server usage, and turns it into a markdown onboarding guide. Your teammate pastes that guide as their first message to get set up quickly.

For claude.ai subscribers on Team and Enterprise plans, the command can also return a share link, which teammates open directly in Claude Code. The markdown guide is what you hand over when the share link doesn't apply to your plan.